To fill in a meeting password automatically when a user pastes a Zoom invite link, a page can read the value that follows `pwd=` in the link. The regex `/pwd=([\d,\w]+)/` captures it from the pasted text (`e.target.value` in an `input` event handler), and the first capture group goes into the password field only if the match succeeded:

```javascript
const pwdMatch = e.target.value.match(/pwd=([\d,\w]+)/);
if (pwdMatch) {
  document.getElementById('password').value = pwdMatch[1];
}
```

The technique comes from the invite-link helper in `zoom-meeting-sdk-web`, the Meeting SDK Web skill of the partner-built Zoom plugin for Claude.